Membership of a compliance group is listed in Anthropic's Compliance API by adding `/members` after the group's identifier. Dropping that suffix retrieves the single group, and dropping the `{group_id}` as well lists the compliance groups. None of these paths includes an organization identifier, since all three sit directly under `/v1/compliance/groups`:

```http
GET /v1/compliance/groups/{group_id}/members
GET /v1/compliance/groups/{group_id}
GET /v1/compliance/groups
```